**First time shipping Linked billing. What's the order of steps to go live, and what do I say about charges?**

Test first, then publish. Use a test customer, a second Claude organization of your own, and confirm two things in the Claude Console: that the customer is linked, and that the bill went to that organization. The test customer pays real money for those requests. Once both checks pass, publish your OAuth app so that customers can link it; until it is live, only people on its **Test users** list can. Before real customers link, state in your product that you bill them only for the Claude usage that they and their users cause in it. Claude Platform OAuth is in beta and might not be suitable for production use.